A translation agency's engineer is restoring a self-hosted Claude Managed Agents backup on Docker Compose. Only the `postgres` service is running, and she is in the old release's Compose directory. She starts hunting for the database user and name to paste into the load command.

She doesn't need them. `$POSTGRES_USER` and `$POSTGRES_DB` stay as written, because the container sets them. She replaces only the key and backup names with their paths. The command creates a second database, decrypts the backup with `age` (1.4.0 or later) and loads it:

```bash
docker compose exec -T postgres sh -c 'psql -U "$POSTGRES_USER" -d postgres \
    -c "DROP DATABASE IF EXISTS ${POSTGRES_DB}_restored" -c "CREATE DATABASE ${POSTGRES_DB}_restored"' \
  && age -d -i cma-backup.agekey cma_server-<old-version>.dump.age \
  | docker compose exec -T postgres sh -c 'pg_restore -U "$POSTGRES_USER" -d "${POSTGRES_DB}_restored" --no-owner --exit-on-error'
```

A successful load prints `DROP DATABASE` and `CREATE DATABASE` with no error after them. If an error appears, she fixes its cause and runs the same command again.